**Reading tools and writing tools in `memory_toolset_20261030`**

The `anthropic_beta_bedrock_agent` data source belongs to the Anthropic Terraform provider (`anthropics/anthropic`, public beta) and describes a Managed Agents agent on Amazon Bedrock. Its memory toolset, `tools.memory_toolset_20261030`, recognizes seven memory tool identifiers. Three of them read and four of them write.

| Identifier | Reads or writes |
|---|---|
| `memory_list` | reads |
| `memory_read` | reads |
| `memory_search` | reads |
| `memory_write` | writes |
| `memory_str_replace` | writes |
| `memory_append` | writes |
| `memory_delete` | writes |

These identifiers show up in the entries of the `tools.memory_toolset_20261030.configs` list. Every entry carries four read-only attributes. `name` is a String that holds the memory tool identifier. `type` is also a String, and its value matches `name`. `enabled` is a Boolean. `permission_policy` gives the permission policy for tool execution.

The seven strings in the table are the available values for `name` and equally for `type`. An entry whose `name` is "memory_search" therefore has "memory_search" as its `type` too, and it configures one of the three reading tools. An entry whose `name` is "memory_delete" has "memory_delete" as its `type` and configures one of the four writing tools. Either attribute is enough to tell which side of the read and write division an entry belongs to.